**Q: I'm new to this. I was told I need an "org admin token" to list the workspaces of a federation rule in the Claude API. Where do I get one?**

What you need is an OAuth access token with the `org:admin` scope, and there are two ways to get it. The first is to log in from the command line and ask for that scope:

```bash
ant auth login --scope org:admin
```

The second is a workload identity federation rule, which can also be the origin of the token. A token from either route satisfies the List Federation Rule Workspaces endpoint (`GET /v1/organizations/federation_rules/{federation_rule_id}/workspaces`) as long as it has the `org:admin` scope. An Admin API key is not a substitute, because this endpoint doesn't accept one.